**Tracking one eval case across rounds without the full viewer**

To see how a single eval case scored from round to round in a `/claude-api hillclimb` run, the full viewer is not required. The claude-api skill has a smaller report with one row per case, giving the primary metric per round and links to each trace file, where the recorded turns can be read. A summary table comes with those rows. This report is the work of the lite builder, `build-report-lite.mjs`.